**Old `ANTHROPIC_AUTH_TOKEN` value still sitting in our environment after moving self-hosted Claude Managed Agents to Foundry. Will it interfere?**

It won't. When `inference.provider` (the setting that selects where model calls go) holds anything besides `anthropic`, the server disregards three variables: `ANTHROPIC_API_KEY`, `ANTHROPIC_AUTH_TOKEN`, and `ANTHROPIC_BASE_URL`. Under `foundry` your leftover token does nothing, and the server authenticates with a Foundry API key or Microsoft Entra ID. A Claude API key isn't needed at all in that setup, and the same goes for `bedrock` and `vertex`.

A single exception exists, and it concerns model gateways that you run. If you tell the server to read your gateway's key from one of those three variables, it reads that variable.